**I added the MCP App code to `server.mjs` in my dice-rolling quickstart server and saved it, but the terminal is still running the server from before. It picks up changes on its own, right?**

No, the quickstart MCP server has to be restarted to pick up your edits. Go to the terminal where it's running and press `Ctrl+C` to stop it. Then start it again from the `mcp-quickstart` folder:

```bash
node server.mjs
```

On the default port you'll see the same startup line as before you added the MCP App (the interactive UI your server provides for a tool):

```text
quickstart-server listening on http://localhost:3000/mcp
```

Do this before running `curl` checks such as `tools/list` or `resources/read`, so that you are testing the edited code.